**The `reg-feed-watcher` skill**

`reg-feed-watcher` is a skill in the regulatory-legal plugin, also called the Regulatory Counsel plugin, in the GitHub repository anthropics/claude-for-legal. It checks regulatory feeds and reports what is new since the last check. Items are filtered by the user's materiality threshold, which is the user's own setting for what counts as "material", and the report groups them by materiality tier. The skill accepts one optional argument that takes a date:

```
--since DATE
```